**A Claude Code plugin that loads but only partly works**

Lucas, a QA engineer, finds that a plugin appears in Claude Code and some of it responds, while other parts fail. Reinstalling on a guess would tell him little, because Claude Code already flags one likely cause.

Both the `/plugin` panel in a session and `claude plugin list` in the shell show a note on a plugin whose dependency install left no `node_modules` directory. The note reads either `The packages it lists are not installed` or `were not installed, because ...`. Such a plugin still loads, but the parts that need the missing packages may not work.

The wording matters. `are not installed` means the dependency install can run but didn't finish, so a retry is worthwhile. `were not installed, because ...` means the install can't run, and the note names the reason.